Tomasz is writing a small internal wrapper function so that his teammates can remove outdated revisions of their skills without assembling URLs by hand. He needs to decide which arguments the function signature should require to locate the thing being removed.

His wrapper will call Delete Skill Version, a beta-reference endpoint of the Claude API. It has two path parameters, and both are strings. The first, `skill_id`, is the unique identifier of the skill. The second, `version`, picks out which version of that skill is to be deleted. They slot into the path in that order:

```
DELETE /v1/skills/{skill_id}/versions/{version}
```

So Tomasz gives his function two string arguments, one for the skill and one for the version, and builds the path from them. He keeps `version` as a string even when its value looks numeric.